**A sandbox pod on GKE with no service-account token**

Diego moves his team's self-hosted Claude Managed Agents sandboxes to GKE and uses its add-on rather than the upstream Agent Sandbox controller. He finds no service-account token in the sandbox pods and wonders how they can still identify themselves.

The GKE add-on's admission policy bans every kubelet-issued credential in a sandbox pod, so another proof is used. The `cma-dispatcher` pod, which hands out work, creates the sandbox itself along with a nonce, a random value made for that sandbox alone. The nonce sits in a Kubernetes Secret that only the pod's `fetch` container reads, and `fetch` presents it to receive the work secret. It is not single-use: the dispatcher accepts it as often as it is presented while the sandbox exists. It does so only from the address of that sandbox's running pod.